**When to use subagents in Claude Code**

Subagents run their own loops in Claude Code and return summaries. Their context is isolated from the main session, so the work they do does not bloat it. They suit tasks that don't need your full conversation context. An `/audit` skill, for instance, can kick off security, performance, and style subagents that each work in isolated context.